**Claude has picked up how I write my emails in Outlook. Where does that live, and do the Word and Excel add-ins have their own version?**

The learned writing style is stored on your device in `claude-mail-style`, one of the IndexedDB databases that Claude for M365 keeps in the browser storage of the Office webview. The database also holds your draft preferences and scratchpad. Only Claude for Outlook uses it, so the add-ins for Word, Excel, and PowerPoint don't read or write it. It is scoped to one user, which makes the writing style guide yours, unlike uploaded skills, which are scoped to the device profile.